**Missing connector users in November 2026 analytics**

Some users who used a connector were absent from connector user counts when their chats had been reached by the session counting change announced on November 20, 2026. For most organizations, a fix from November 23 brings most of them back for days from November 19, 2026 (UTC) onward, so numbers already pulled for those days can change. The affected fields are `managed_auth_distinct_user_count` and `individual_auth_distinct_user_count` in the Get Connector Usage endpoint of the Claude Enterprise Analytics API. The new session rule can also raise or lower other counts in the skill, plugin, and connector usage endpoints.